The evaluation step of the delegation diligence loop, a method from Claude Academy's Claude 101 course for testing AI on an analysis you already completed, rests on three questions. What did the AI produce? How did it approach the task? How did it communicate its findings? You ask them after working with the AI to reproduce your past analysis, and the answers point to gaps that you address by refining your delegation before testing again.